**Six green cells and one blank**

A brewery-operations startup builds a fermentation-tracking chat that stays open for a whole batch and recaps itself without stopping the brewer. It is tested on Claude Fable 5.1, Claude Fable 5 and Claude Opus 4.7, and the team is filling in a grid of where each can be sold.

The recap is background compaction, a Messages API beta (header `compact-2026-09-04`) that produces a summary while new turns keep arriving. All three models share one pattern. They are listed on the Claude API, Amazon Bedrock, Amazon Bedrock (bedrock-runtime), Claude Platform on AWS, Claude Models on Google Cloud (Google managed) and Microsoft Foundry (hosted on Anthropic). The blank is Microsoft Foundry (hosted on Azure), which lists none of the three. A customer there needs another model, for example Claude Opus 4.8, which that hosting does list.